**From a newer developer:** Okay, I listed my session's files and can see the report that my Claude Managed Agents agent made. So close! What pulls the real thing down to my server?

**An experienced user writes:** Take the file's ID and request its content. The Files API endpoint is `GET /v1/files/{id}/content`. In the TypeScript SDK, the matching beta call is `download`, and it hands back a `Response`:

```ts
const response = await client.beta.files.download(id);
```

You then read the bytes from that `Response` and store them wherever you like. This is the route for artifacts that an agent saved in `/mnt/session/outputs/`. The `/content` suffix matters when you call HTTP directly, since `GET /v1/files/{id}` without it returns the file's metadata.